**Why stripping beta headers at a gateway causes 400 errors in Claude Code**

*Q: I assumed beta headers were optional extras, so our gateway drops them and passes the JSON body along. Now Claude Code users see 400s. What did I miss?*

Those headers are half of a pair. When a Claude Code capability adds a request body field, it generally comes with a matching beta header, and the two have to arrive together. Remove the header while keeping the body and you get `400` errors. The same happens if the gateway hands an Anthropic-format body to an upstream that expects another schema. Content inspection is a third route to the same failure: rewriting or redacting the body separates the pair just as stripping does. Let the gateway read requests, but forward them unmodified.